**Q: Two things to wire into a Claude Managed Agents agent: our issue tracker vendor's MCP server, and know-how about our release process. Same field or different ones?**

Different ones. In the Claude Managed Agents beta, the vendor's server goes in `mcp_servers`, the field for MCP servers, which provide standardized third-party capabilities. The release-process know-how fits `skills`, the field for Skills, which supply domain-specific context with progressive disclosure. A quick way to sort future additions is to ask whether the item is a capability from a third party (`mcp_servers`) or context about a domain (`skills`). Both fields are optional, and one agent can use both.